**Writing the handover note for an aging integration**

Before moving teams, the maintainer of a crop-advisory chatbot is writing down what a successor could break. Some farm cooperatives pay for their own Claude usage under the app's oldest permission, and he wants the hazards in two lines.

The product runs on Linked billing, in beta on Claude Platform OAuth, and the old permission is the deprecated scope `org:billing_attribution`. Its two rules fit the note:

1. **Request it by itself.** A pushed authorization request that pairs it with `billing:attribution` or `offline_access` is refused with `invalid_scope`.
2. **Treat removal as permanent.** After an admin removes it on the app's **Permissions** tab in the Claude Console, adding it again is impossible.

When a cooperative should get tokens of its own, the request drops the old name and asks for `billing:attribution offline_access`.